An in-house lawyer at a manufacturer oversees a breach of contract suit run by an outside firm. Before the next strategy call, she wants to see each thing the company must prove lined up beside the evidence for it, and above all the places where nothing is there.

The `/claim-chart` skill does this job. It belongs to the litigation-legal plugin in Anthropic's GitHub repository anthropics/claude-for-legal. The skill builds or reviews an element chart of one of two kinds: a patent claim chart (for infringement, invalidity, or review of an existing chart) or a civil element chart for any cause of action or defense. Her contract claim calls for the civil kind.

Every cell in the chart is pin-cited, meaning it points to the exact place in the underlying material. Gap detection is the priority output, so the missing proof she asked about is the main result.